**Letting stakeholders approve an agent's work before it runs**

Stakeholders who want to sign off on an agent's approach need a lasting document to read first. With the Claude Agent SDK, a developer can run the agent with `permission_mode="plan"` so that it outlines steps without changing anything, capture the resulting plan in application code, and write it to a markdown file for review. The Claude Cookbook's Python chief of staff agent calls this practice plan persistence.